To act on finished objects during a stream rather than on deltas, watch for two events from the Anthropic Python SDK's `MessageStream`. A fully accumulated Message is delivered as `event.message` on the event whose type is `message_stop`. Each fully accumulated ContentBlock is delivered as `event.content_block` on the event whose type is `content_block_stop`.

```python
with client.messages.stream(
    max_tokens=1024,
    messages=[{"role": "user", "content": "Say hello there!"}],
    model="claude-sonnet-5-6",
) as stream:
    for event in stream:
        if event.type == "message_stop":
            print("message done:", event.message)
        elif event.type == "content_block_stop":
            print("block done:", event.content_block)
```

The `client` variable is a synchronous `Anthropic` client.